`max_uses` is an optional field on the Claude API advisor tool definition (beta). The advisor tool lets the request's executor model consult a higher-intelligence advisor model for planning, and `max_uses` caps how many of those consultations can happen. The cap is counted per request. The following definition allows up to three consultations in a request, with three chosen only as an example value:

```json
{
  "type": "advisor_20260301",
  "name": "advisor",
  "model": "claude-opus-5-6",
  "max_uses": 3
}
```